`io.modelcontextprotocol/clientCapabilities` is the `_meta` field in which a Model Context Protocol (MCP) client declares its capabilities, and in protocol version `2026-07-28` it does so on every request. Its counterpart on the server side is the `capabilities` object returned by `server/discover`. Together the two declarations tell each party which primitives the other can handle, such as tools, resources and prompts, and whether change notifications are available. With this knowledge, unsupported operations are never attempted.